A solo developer of a houseplant-watering reminder asked Claude Opus 4.5 to add a snooze option. The result included three new files, a pluggable scheduling layer, and settings for snooze policies that she never mentioned.

Those are the recognizable signs of overengineering: extra files, unnecessary abstractions, and flexibility that nobody requested. Claude Opus 4.5 and Claude Opus 4.6 both tend this way. When it shows up, add specific guidance that keeps solutions minimal. Anthropic's sample prompt starts like this:

```text
Avoid over-engineering. Only make changes that are directly requested or clearly
necessary. Keep solutions simple and focused:
```

Four rules follow. Scope rules out work beyond the request. Documentation leaves unchanged code uncommented. Defensive coding limits validation to system boundaries. Abstractions rules out helpers for one-time operations and designing for hypothetical future needs.